PulseAudio is one of two audio setups that the Zoom plugin's video-sdk/linux skill gives for running the Zoom Video SDK on headless Linux (Docker or WSL). After it is installed and started, `pactl` creates a virtual speaker and a virtual mic, and `~/.config/zoomus.conf` gets `system.audio.type=default` under `[General]`. The alternative is to use the SDK's `IZoomVideoSDKVirtualAudioSpeaker` and `IZoomVideoSDKVirtualAudioMic` interfaces.

```bash
sudo apt install -y pulseaudio
pulseaudio --start

pactl load-module module-null-sink sink_name=virtual_speaker
pactl load-module module-null-source source_name=virtual_mic

mkdir -p ~/.config
cat > ~/.config/zoomus.conf << EOF
[General]
system.audio.type=default
EOF
```